**Q: What's the difference between the plain and ".Shared" mail and calendar permissions in Claude Desktop's Microsoft 365 connector?**

The `.Shared` versions add content that has been shared with the signed-in member. All four are read-only and are pre-selected as Default under **Access** on the Microsoft 365 card of the Claude for Government Config page.

- `Mail.Read` lets Claude read the member's mail.
- `Mail.Read.Shared` lets Claude read the member's mail and mail in mailboxes shared with the member.
- `Calendars.Read` lets Claude read the member's calendar events.
- `Calendars.Read.Shared` lets Claude read events on the member's calendars and shared calendars, and find free meeting times.

If members want Claude to look for an open meeting slot, `Calendars.Read.Shared` is the permission that covers it. Each one must also be approved on the Entra app registration.